**Lab exercise: adapt an `oauth_exchange` block for a Kubernetes install**

*Starting point.* This block lets a self-hosted Claude Managed Agents server get short-lived tokens for a model gateway:

```yaml
inference:
  credentials:
    supplier: oauth_exchange
    assertion:
      url: "https://app.example.com/assertion"
      auth: { type: mtls, cert_file: /etc/callback/client.pem, key_file: /etc/callback/client.key }
    exchange:
      token_url: "https://login.example.com/oauth2/token"
      grant_type: "urn:ietf:params:oauth:grant-type:jwt-bearer"
```

**Task 1. Say what each sub-block does.**
*Solution.* `assertion` covers the first step: the server calls the HTTP callback you built and receives a signed statement, usually a JWT. `exchange` covers the second: the OAuth token endpoint accepts that statement and issues the access token sent to the gateway.

**Task 2. Deliver the client certificate to servers running on Kubernetes.**
*Solution.* Put the certificate files, along with any client secret, in a Secret. Give its name in the chart value `server.extensionFiles.secretName`. Then point `cert_file`, `key_file`, and `secret_file` at the files' paths under `/run/cma-server/extension-files/`:

```yaml
auth: { type: mtls, cert_file: /run/cma-server/extension-files/client.pem, key_file: /run/cma-server/extension-files/client.key }
```

**Task 3. The callback's owners would rather check a bearer token than a certificate. What changes?**
*Solution.* Only `assertion.auth`, which becomes a `bearer_file` entry naming the file the server reads the token from:

```yaml
auth: { type: bearer_file, token_file: /etc/callback/token }
```

**Task 4. A teammate mentions `ca_file` and `renew_before`. Where are they defined?**
*Solution.* The starting block shows neither. Look them up in the Configuration reference, in the tables for model gateway settings and short-lived token settings.